**Three is the ceiling across all installs of an MCP tunnel**

Three Docker Compose hosts serving one Claude Enterprise MCP tunnel leave no room for a fourth host or for a Helm pod. A cluster with one pod plus one added host leaves room for one more. The arithmetic is the same in both examples: count one for every pod and one for every host, over all installs of the tunnel, and stay at three or below. What is being counted is the tunnel client.